**Q: I'm converting a whole semester's notes, chapter by chapter, in separate Claude chats. How do I keep chapter 7 from looking different from chapter 1?**

Create a Project. In Claude, a Project maintains context across conversations, which suits the job of converting multiple chapters of handwritten notes into LaTeX course materials. Within the Project, Claude remembers your visual preferences, your theorem numbering scheme, your color choices and your formatting standards. If you settled on a particular color for example boxes and a particular way of numbering theorems while working on an early chapter, those choices carry into the conversations for later chapters. Set up the Project for the course and convert each chapter inside it so that the set stays consistent.